**Prompting for shorter answers**

Prompting for shorter answers is a latency lever on the Claude API: you ask Claude to emit fewer tokens by outlining the output shape you want, ideally with an example. The Claude Cookbook on latency optimization recommends asking for a shape wherever the model writes more than anyone reads. In this Python line, `MEMO_SYSTEM` is the existing system prompt and `TWO_LINES` holds the format, a decision and a one-sentence reason.

```python
shaped = f"{MEMO_SYSTEM}\n\nRespond in exactly two lines and nothing else:\n{TWO_LINES}"
```